**Is there a separate `image` parameter on `messages.create`?**

*I looked for something like `image=` in the Anthropic Python SDK and found nothing. Where does a picture go?*

Images go inside the message itself. In the Claude Messages API, a `user` message's `content` can be a list of content blocks. An image is one such block, marked `"type": "image"`, and it sits alongside your `text` blocks. Its `source` object says where the picture comes from:

```python
"content": [
    {
        "type": "image",
        "source": {"type": "url", "url": "https://platform.claude.com/docs/images/vision-example.jpg"},
    },
    {"type": "text", "text": "Describe this image."},
]
```

Notice the two `type` fields. The outer one identifies the block, and the one inside `source` is `"base64"`, `"url"` or `"file"`. On Amazon Bedrock and Claude Models on Google Cloud (Google managed), the inner value must be `"base64"`.